**How long did it take bunq to integrate Claude, and what made that timeline possible?**

It took just days. According to Anthropic's bunq customer story, the main reason was bunq's in-house LLM router, a system that manages different models, providers and configurations. bunq's internal benchmarks helped as well. In the team's words, "Our internal benchmarks and LLM router made it easy to test and integrate quickly." bunq's team also credited support from Anthropic, saying "The Anthropic team was always on hand to support us, from optimizing prompts to scaling up capacity." The short timeline therefore rested on infrastructure bunq already had in place, along with that help from Anthropic.